**Q: How are workers dispatched in a siege wave, and what about questions nobody answers?**

At the wave step of `/math-proof:siege`, a skill in the math-proof plugin for Claude Code, one worker sub-agent is launched per query file, and all of them go out in a single message. Rounds before the escalation round ESC_ROUND (4 by default) use `math-proof-worker`; from ESC_ROUND on, every worker is a `math-proof-worker-deep`. The `ledger.py` script's `answers` verdicts show which queries were answered, and those not answered get one re-run. After that the FLOOR stop rule applies, where FLOOR is the fewest queries of the wave that may come back answered or partial.